**A string check no longer guards beta content blocks in the TypeScript SDK v1**

Before v1 of `@anthropic-ai/sdk`, TypeScript code for the Claude API could assume that content which was not a string was a list of blocks:

```typescript
const types =
  typeof message.content === "string" ? [] : message.content.map((block) => block.type);
```

In v1 (API version `2026-10-21`) a beta message has a third case, `undefined`, and this branch would pass it to `.map`. Flip the condition so that mapping happens only when `Array.isArray(message.content)` is true, and return `[]` otherwise. An annotation written as `BetaMessageParam["content"]` also carries `undefined`. When only user or assistant content is meant, write `BetaMessageContentParam`.